**Q: I remember that Claude Desktop's built-in SSH client doesn't verify host keys when you go through a `ProxyCommand`. Still true?**

Only for old versions. Before Claude Desktop 2.9939.0, the built-in client skipped host key verification for hosts reached through a `ProxyCommand`. From that version on, those hosts face the same check as a host that the app reaches directly. In practice, the host's key must be a plain entry in the device's `~/.ssh/known_hosts`, since the built-in client neither prompts to accept a new key nor evaluates `@cert-authority` entries. If a proxied SSH remote session worked on an older version and fails after an update, connect to the host once from a terminal so that its key is recorded.